Three hundred requests per minute is the shared allowance for every `GET` and validation request to the Plugins API, which the Claude API offers to Claude Enterprise organizations. Requests count against the organization in which the key was created; for a key without its own organization, they count against the parent organization. A job that reads the shares of many Plugins draws on this same allowance each time it calls List Plugin Shares at `GET /v1/organizations/plugins/{plugin_id}/shares`.